An Admin at a logistics firm has been polling dispatchers by hand to learn what they do with Claude. On Claude Enterprise, a smart report answers that by analyzing a sample of session transcripts. With smart reports turned on (they are off by default), he creates one like this:

1. Open **Analytics > Smart reports** (claude.ai/analytics/insights) and click "New report."
2. Type a name.
3. Select a team or department, if the organization has RBAC (role-based permission) groups or SCIM-provisioned department or cost center fields.
4. Select a date range, up to the last 28 days, and the products to include.
5. Preview how many sessions will be sampled.
6. Click "Add files" to add documents that help Claude tailor the report.
7. Choose who to share it with.
8. Choose a report template, questions, and any custom insights.
9. Click "Create report."

Each organization can run 10 reports per month at no charge.